On Monday the watcher script for a piano-practice app ran cleanly. By Friday each attempt to fetch the cases that Anthropic sends ends in a 403, though nobody touched the code. The one change that week was administrative: the app's Claude organization joined a parent organization.

That change explains the error. The script calls the Safety Cases API, a beta part of the Compliance API on Claude Platform, with a Console Admin API key. Keys created before an organization joins a parent organization lose access to this API at the join, and they return 403 from then on.

The repair is a new key. An organization admin creates another Console Admin API key, the developer swaps it into the script, and a 200 response from listing Safety Cases confirms access. The old key can be deleted if nothing else needs it.